**Q: My app already talks to Claude Managed Agents in beta. Now that we're adding dynamic workflows, I've been hunting for the new header value and can't find it. What's it called?**

You can stop hunting, because the only beta header listed as required is the Managed Agents one:

```
managed-agents-2026-04-01
```

No separate header for workflows is listed. Dynamic workflows let an agent write a workflow (a program that runs many agents and combines what they return) and start runs of it, and the feature is in beta on every model. What's specific to the feature is in the agent's configuration: the `workflows` setting in the `multiagent` block turns it on or off. In C# and Go, those names are `Workflows` and `Multiagent`.